The PubMatic MCP (Model Context Protocol) connector is listed in the Claude marketplace and lets people manage campaigns, deals, reporting, and inventory in PubMatic directly from Claude using natural language. According to its listing, the connector "brings agentic AdTech into Claude." A user connects a PubMatic account and can then run reporting, troubleshoot and manage deals, and configure inventory through conversational prompts. Which tools appear depends on the type of PubMatic account that is connected.